Cowork in the cloud and Projects (beta) are the two options Anthropic names for people who want to continue working from a phone now that Dispatch in Claude Cowork is retired. The recommendation appears in the Claude changelog entry dated December 11, 2026, which reads: "To keep working from your phone, use Cowork in the cloud or Projects (beta) on eligible plans."